**Checking the setup before rollout**

Nadia, an IT lead at a nonprofit, has finished her configuration and wants proof that requests reach Amazon Bedrock before she sends it to staff. Her **Models** list is still empty.

The in-app **Test connection** button in Claude Desktop on 3P (third-party) gives her that check. With in-app AWS sign-in, where users sign in through IAM Identity Center inside the app, the button completes the AWS sign-in if needed. It then sends a short test request to a model from the **Models** list through the app's Claude Code runtime.

Nadia must add at least one model first, because this credential type cannot discover models automatically. The test behaves the same way with a named AWS profile, set through `inferenceBedrockProfile`, so her developers who use the AWS CLI also need a model listed.